**Q: For the Linear × Claude Managed Agents quickstart, I put my API key in `.env`, so `ant apply .` should just work, right?**

No, on both counts. The `ant` CLI's `ant apply` does not read `.env`. It needs either `ant auth login` or an exported `ANTHROPIC_API_KEY`. The CLAUDE.md in `managed-agents/linear` of anthropics/claude-quickstarts also says to name the directories rather than passing `.`:

```bash
ant auth login
ant apply --yes agents environments
```

Two flags are worth knowing. `--yes` skips the confirmation prompt, and the file tells Claude to pass it because Claude has no terminal for that prompt. `--dry-run` shows the plan first.